**To save a round trip, could I push one authorization request to `auth.claude.com` at server startup and reuse its `request_uri` for everyone who signs in with Claude?**

That isn't how the flow works. Your back end makes a new pushed authorization request (a `POST` of the sign-in values to `/v1/oauth/par`) on each click, and the returned `request_uri` is valid for only 600 seconds. After each request, save four items in that user's session: `state`, `nonce`, the code verifier and the `request_uri`.

The `request_uri` goes into the browser redirect. The stored `state`, `nonce` and code verifier serve the steps that follow: checking the callback, exchanging the code, and validating the ID token. Signing in with Claude is a Beta Service and might not be suitable for production use.